The "Before upload" checklist in Anthropic's Complete Guide to Building Skills for Claude has six items. Three concern triggering, meaning when the skill gets used: test that it triggers on obvious tasks, test that it triggers on paraphrased requests, and verify that it doesn't trigger on unrelated topics. The builder then confirms that functional tests pass and, if applicable, that tool integration works. The last item is compressing the skill as a .zip file.